An IT administrator at an engineering consultancy is tidying up roles. Kenji has audited GitHub permissions and now wants to know whether anyone on the Claude side can switch off the approval checks on pull requests.

Yes: a person with an Owner role in the Claude organization can. Claude Approvals adds a check to GitHub pull requests that follows a policy file, and an organization can also have an organization policy. An Owner can:

- pick another config repository
- turn off the organization policy
- turn off Approvals for a GitHub organization
- turn off Approvals for a repository whose **Edit** dialog shows **Claude Approvals**
- turn off Approvals for the whole Claude organization

Kenji therefore adds the Claude organization's Owners to his audit, next to the GitHub accounts that can merge policy changes or stop requiring the check.